**`messages` as an append-only history for Claude tool use**

In an agentic loop (code that keeps running tools for Claude until it stops requesting them), `messages` is created once, before the first request, and only grows afterward. You append each new turn to it and pass the same list to every `client.messages.create` call in the Anthropic Python SDK. Because nothing is rebuilt per request, each call to the Claude API carries everything that happened earlier.

```python
messages = [{"role": "user", "content": "Book a design review on March 30, 2026 at 3pm."}]

# later, after each response that requests a tool:
messages.append({"role": "assistant", "content": response.content})
```